A 404 response from a Claude Managed Agents stream URL has two possible meanings. Either the path or an ID in it is wrong, or the request lacks the managed-agents beta header. The second cause applies because the thread endpoints, such as `GET /v1/sessions/{sid}/threads/{tid}/stream`, are beta-gated: for a request that omits the header, they don't exist. Troubleshooting therefore means checking the path, the session and thread IDs, and the presence of the header.